**Non-English plugin names are accepted if lowercase**

A plugin called `отчёт-2` passes the naming rule, because lowercase letters from any alphabet count alongside digits and hyphens. `Report_2` fails for its capital letter and its underscore, and spaces or other punctuation fail too. The rule governs the required `name` field, capped at 64 characters, in the manifest of a plugin uploaded through the Plugins API for Claude Enterprise. An upload carries that manifest once, at `.claude-plugin/plugin.json`. The same file limits `description` to 500 characters and `displayName` to 64.